Every new analyst on Farah's data team gets a laptop where Claude Code already has the team's plugins and MCP (Model Context Protocol) servers, installed through managed settings. Farah wants to retire `managed-settings.json` and run everything from the Enterprise Admin Console, and she is listing what would be lost.

Those installs belong on her list. The console can't install plugins or MCP servers for developers in Claude Code in the terminal. It can restrict servers, for example through `deniedMcpServers` in the JSON on its **Claude Code** page, but installing them needs managed settings on the computer.

If the team can't do without the preinstalled plugins and servers, Farah should keep managed settings on the laptops beside the console instead of removing them completely.